Sora 2 Image-to-Video, which QuickDesign calls `sora2-i2v`, fits a narrow kind of brief according to the QuickDesign skill in anthropics/claude-plugins-community. The video should be a single shot lasting 4, 8 or 12 seconds, with no multi-segment cuts needed. Voice continuity across segments must also not be required. The skill gives the reason for that last condition: Sora 2 does not accept `audio_urls`.